**Q: How big is Lacuna Research's coverage? Numbers, please.**

The Claude marketplace listing for the Lacuna Research connector gives four counts. It claims over 2.3 million papers and preprints, 215,000 authors, 6,200 venues and 28,000 research directions. Venues here include ML conferences such as NeurIPS and ICML. The listing says this coverage runs across deep learning, computer science and AI. These figures are the listing's own statement of what Lacuna, a knowledge graph of machine learning and AI research, makes searchable through Claude.